# Decision Guide: Matching the competitive-brief Skill to Your Goal

Anthropic's product-management plugin, in the anthropics/knowledge-work-plugins repository, includes a competitive-brief skill for competitive analysis. Before any research, the skill has Claude ask three things: which competitors or feature area to analyze, which focus to take (full product comparison, specific feature area, pricing/packaging, go-to-market, or positioning), and what decision the brief will inform. The purpose you have in mind determines your answer to the last question.

**If you are shaping product strategy or prioritizing features,** give product strategy or feature prioritization as the context. The brief's Strategic Implications section asks what to build, accelerate or deprioritize, how to adjust positioning or messaging, and what to monitor going forward.

**If you are deciding where to differentiate versus achieve parity,** the skill's description names that as an intended use, and Strategic Implications poses the same question directly.

**If you are equipping a sales team,** give sales enablement as the context. Building sales battle cards is another intended use. After the brief is generated, Claude is told to offer battle cards for competitive deals and to offer a draft "how to win against [competitor]" guide.

**If you are preparing board or investor materials,** give investor/board materials as the context. The follow-up offers include a one-page summary for executives.

**If you need to keep watching a competitor,** the follow-up step includes an offer to set up a monitoring plan for competitive moves.

Whatever the goal, the skill also tells Claude to ask afterward whether you want to dive deeper on any section.